**Details worth keeping when you report a browser problem**

The URL that didn't load, the 30 seconds spent waiting, and the reference that went stale are details Claude can use to choose its next action. Put them in the error text of a browser use tool (`browser_toolset_20260801`) result instead of reducing them to `Error: navigation failed`. Add a recovery hint when one exists. For an outdated element reference, the cause and the remedy fit on one line:

```text
Error: ref_3 is stale or not found on the current page. Re-read the page to get fresh references.
```